**Q: Honestly, my code editor already has an AI assistant. Why would anyone bother with Claude's text editor tool?**

The text editor tool in the Claude API is aimed at situations that an editor's built-in assistant doesn't cover. It becomes valuable in three cases:

- You are building an application that needs to edit files programmatically.
- You are working in an environment without access to a full-featured code editor.
- You want file editing integrated directly into your own Claude-powered application.

In each case Claude can ask to view, create and modify files through the tool, while your application supplies the functions that perform those operations. The tool's schema is already built into Claude.